`global.anthropic.claude-opus-4-6-v1` is the model ID of Claude Opus 4.6 on Amazon Bedrock. Bedrock serves this model on the `bedrock-runtime` endpoint, which covers the InvokeModel and Converse APIs. The ID follows the Bedrock style and differs from the plain `claude-opus-4-6` string that identifies the model on the Claude API and the other platforms that offer it.